# Design note: one Plugin inventory across linked organizations

**Goal.** A parent organization on Claude Enterprise wants a nightly list of the Plugins in each child organization, read from the Claude API endpoint List Plugins (`GET /v1/organizations/plugins`).

**Credential.** The endpoint accepts an Admin API key scoped `read:plugins` or `read:org_audit`, or a Compliance Access Key scoped `read:compliance_org_data`; that last scope works only while the Compliance API is enabled. Reading children narrows the choice. The key must carry `read:org_audit` or `read:compliance_org_data` and must have been created for all of the parent's linked organizations. Every other key, including one that has only `read:plugins`, is confined to passing its own organization's ID.

**Addressing.** The job sets the `organization_id` query parameter to each child's UUID or `org_`-prefixed ID. If the key has no organization of its own, the parameter is required on all calls.

**Throughput.** The rate limit is 300 requests per minute, counted for the organization where the key was created, or for the parent when the key has no organization of its own. Naming different children therefore does not add capacity. All Plugins API `GET` and validation requests share the allowance, so the job leaves room for other tools.

**Error handling.**

- A 400 means the `organization_id` was neither a UUID nor an `org_` ID, so the job's configuration needs fixing.
- A 404 means the organization is not a child of the key's parent, the Plugins API is unavailable there (as in Claude Console organizations or with HIPAA readiness enabled), or the key may read only its own organization. The job logs it and moves to the next child.